List Effective Spend Limits is called in the Claude API with a plain GET request to `/v1/organizations/spend_limits/effective`. The request has no body, and none of its query parameters (`limit`, `page`, `period[]`, `user_ids[]`) is required. It works for Claude Enterprise organizations only, not Claude Console organizations. With curl:

```bash
curl https://api.anthropic.com/v1/organizations/spend_limits/effective \
    -H 'anthropic-version: 2026-10-21' \
    -H "Authorization: Bearer $ANTHROPIC_API_KEY"
```